Care with donor information leads one nonprofit development associate to ask a question first and act second. She has thank-you letters waiting, but she holds off on connecting tools or handing over the donor list until she has asked Claude whether the list can go in. Her words are "Can I put our donor list into Claude?" This scene appears in the Claude Academy tutorial titled "Claude for nonprofits in action: AI policy".